An integrations engineer at a retail chain sees two fields with identical values in the reply she gets after removing a key configuration, and her parsing code currently reads the shorter one. She asks which field she should depend on.

In the response of the Claude API's Delete External Key endpoint (`DELETE /v1/organizations/external_keys/{external_key_id}`), the `id` field is deprecated, and `external_key_id` is the field to use instead. Both hold the ID of the deleted External Key, and `id` always has the same value as `external_key_id`:

```json
{
  "id": "ekey_01AbCdEfGhIjKlMnOpQrStUv",
  "external_key_id": "ekey_01AbCdEfGhIjKlMnOpQrStUv",
  "type": "external_key_deleted"
}
```

Because the values always match, switching her parser from `id` to `external_key_id` changes nothing in the value it extracts.